**Worked example: moving a memory on Claude Platform on AWS**

A developer on Claude Platform on AWS wants to reorganize a memory store, a beta feature in which each memory is a text document at a path. One memory at `/draft` needs a better location, and there are four candidates.

- `recipes/soup` is invalid because a memory path must start with `/`.
- `/recipes//soup` is invalid because it contains an empty segment.
- `/recipes/../soup` is invalid because no segment may be `..` or `.`.
- `/recipes/café/soup` is valid, provided that it is in Unicode Normalization Form C.

The last candidate has 3 segments, within the allowed 1 to 20. It is well under the 1,024-byte maximum and above the minimum length of 2, and it fits the pattern `^(/[^/ ]+)+$`. It also contains no control characters, no format characters, and neither of the separators U+2028 and U+2029, all of which are forbidden. Because paths are case-sensitive, the developer settles on lowercase `recipes`, which is distinct from `Recipes`.

On AWS the Update a Memory request goes to the regional host `aws-external-anthropic.$AWS_REGION.api.aws`. Curl signs it through `--aws-sigv4`, with the access key and secret passed in `--user`. The call below also sends the session token and the workspace ID as headers:

```bash
curl https://aws-external-anthropic.$AWS_REGION.api.aws/v1/memory_stores/$MEMORY_STORE_ID/memories/$MEMORY_ID \
    -H 'Content-Type: application/json' \
    -H 'anthropic-version: 2026-10-21' \
    -H 'anthropic-beta: agent-memory-2026-07-22' \
    --aws-sigv4 "aws:amz:$AWS_REGION:aws-external-anthropic" \
    --user "$AWS_ACCESS_KEY_ID:$AWS_SECRET_ACCESS_KEY" \
    -H "x-amz-security-token: $AWS_SESSION_TOKEN" \
    -H "anthropic-workspace-id: $ANTHROPIC_AWS_WORKSPACE_ID" \
    -d '{"path": "/recipes/café/soup"}'
```

The memory keeps its `id`, and its text is unchanged because the body omits `content`.